A vulnerability, a failed test or a regression can surface after code has already shipped. For those cases, the Claude Marketplace listing for Cosmos by Harness says the product does two things: it prepares a correction, and it verifies the correction against the checks that are required. This capability appears in the listing as "Findings back to fixes".